**Q: To cut traffic to our identity provider, I cache its JWT and wrap the Anthropic token exchange in a retry loop. Good practice?**

Not for Workload Identity Federation, where a workload exchanges a JWT from its identity provider for a short-lived Claude API access token. JWTs with a `jti` claim are single-use by default, so a cached token that has been exchanged once is rejected with the reason `jti_reused` the next time.

A workload that fetches its own identity tokens should mint a fresh JWT for every exchange. Check the retry loop in particular, because retries are the usual cause of reuse. Move the call to your identity provider inside the loop, so that each attempt presents a new JWT instead of resending the earlier one.